**Tying an AWS key to one platform and one customer**

Two IDs bind a customer's AWS key to their account with a platform under Enterprise Frontier Safeguards (EFS) on Claude Platform: the platform's organization UUID and the customer's user profile ID. No workspace restriction is placed on the key. What the platform needs back is a single value, the key's ARN. In AWS KMS, both IDs are expressed as encryption context conditions, which replace the `StringEquals` block of the key policy:

```json
"StringEquals": {
  "kms:EncryptionContext:anthropic:org_uuid": ["<ORGANIZATION_UUID>"],
  "kms:EncryptionContext:anthropic:user_profile_id": ["<USER_PROFILE_ID>"]
}
```